**Getting Claude Code to suggest plugins from your marketplace**

*Q: New to this. I heard Claude Code can recommend our internal plugins when someone opens a matching project. What has to be in place?*

As the marketplace owner, attach `relevance` signals to your entries, which tell Claude Code when a project matches. Suggestions then show up only if three conditions all hold:

1. The marketplace is registered on the user's machine.
2. Managed settings list its name in `pluginSuggestionMarketplaces`.
3. The same policy declares its source, either as its `extraKnownMarketplaces` entry or as an entry in the `strictKnownMarketplaces` allowlist.

The official marketplace needs only its name listed. Separately, in a cloud session's conversation or the desktop app's Code tab, Claude can suggest plugins regardless of `pluginSuggestionMarketplaces`.